**Design note: tool handling in a Python agent on Claude Opus 5.6**

An agent built on the Messages API often forces a specific tool at some steps and swaps its tool list as the task moves on. Claude Opus 5.6 requires a different design for both habits.

**Choosing a tool.** The `tool_choice` types `any` and `tool` produce a 400 error on Claude Opus 5.6, on the token counting endpoint as well. This affects code written for Claude Opus 5, 4.8, 4.7, 4.6, 4.5, 4.1 or Claude Sonnet 5. The agent uses `auto` with strict tool use or structured outputs, and the prompt states when the tool applies. A Python SDK call that once passed `tool_choice={"type": "tool", "name": "get_weather"}` becomes:

```python
client.messages.create(
    model="claude-opus-5-6",
    max_tokens=1024,
    tools=[{**tool, "strict": True} for tool in tools],
    tool_choice={"type": "auto"},
    messages=[{"role": "user", "content": "What is the weather in Paris? Use the get_weather tool."}],
)
```

No call is guaranteed, so the loop handles replies lacking a `tool_use` block.

**Deciding which tools are strict.** The sample applies `strict` to all tools, but only custom tools with an `input_schema` inside the JSON Schema limitations qualify. For instance, each object needs `additionalProperties: false`. Strict tools also call for stripping nonstandard schema keywords and for code that deals with output failing the schema.

**Changing the tool set.** Claude Opus 5.6 runs a prefix check on returned thinking blocks, which fails if the `tools` ahead of them changed. The agent therefore adds or removes tools through a system message, a beta feature that needs the beta header for the platform in use. This append-only approach preserves prompt cache hits.